Three nested values are needed in Go to give the Claude Managed Agents agent toolset auto as its default permission policy (beta API). The outermost is the toolset's block of defaults, `DefaultConfig`. Within it, `PermissionPolicy` is a union from which one variant is chosen. The innermost value is that choice, written `OfAuto: &anthropic.BetaManagedAgentsAutoPolicyParam{}`. Built step by step, the long type names are easier to follow:

```go
policy := anthropic.BetaManagedAgentsAgentToolsetDefaultConfigParamsPermissionPolicyUnion{
    OfAuto: &anthropic.BetaManagedAgentsAutoPolicyParam{},
}
defaults := anthropic.BetaManagedAgentsAgentToolsetDefaultConfigParams{
    PermissionPolicy: policy,
}
tool := anthropic.BetaAgentNewParamsToolUnion{
    OfAgentToolset20260401: &anthropic.BetaManagedAgentsAgentToolset20260401Params{
        DefaultConfig: defaults,
    },
}
```